**Running a single cloud session on a self-hosted environment**

Sometimes one Claude Code cloud session should run on a self-hosted environment other than the default stored in `remote.defaultEnvironmentId`. Editing the setting isn't needed for this, because a command-line override wins over the stored default for just the session being created. Self-hosted environment IDs begin with `ccpool_`, and you give such an ID to the `--environment` flag.